**Our gateway validates tokens as an OAuth resource server. Does Claude Desktop send an access token or an ID token?**

By default it sends the ID token. In Claude Desktop on 3P (third-party deployments), the `bearerTokenType` attribute of `inferenceGatewayOidc` accepts `id_token` (the default) or `access_token`. A gateway, proxy or server that validates as an OAuth resource server, as yours does, calls for `access_token`.

The choice changes the audience (`aud`) that your gateway checks. An ID token's audience is the `clientId` of the desktop app registration. An access token's audience must be your gateway, proxy or server itself. In either mode the gateway has to check `aud`, or it accepts any token from your tenant. `inferenceGatewayOidc` is deprecated in favor of `inferenceIdpOidc`, with no end date.